`PostToolBatch` is a hook event in the TypeScript Agent SDK (`@anthropic-ai/claude-agent-sdk`). It fires a single time for a batch of tool calls, once all of them have resolved and before the next request goes to the model. The callback receives a `PostToolBatchHookInput`, which extends `BaseHookInput` with a `tool_calls` array. Each element names the tool, holds its input and tool use ID, and may include a `tool_response`.

```typescript
type PostToolBatchHookInput = BaseHookInput & {
  hook_event_name: "PostToolBatch";
  tool_calls: PostToolBatchToolCall[];
};

type PostToolBatchToolCall = {
  tool_name: string;
  tool_input: unknown;
  tool_use_id: string;
  tool_response?: unknown;
};
```